Attachment to a single IAM user is the narrow way to apply the Deny policy that blocks long-term Amazon Bedrock bearer tokens, the API keys that can call Claude without AWS request signing. Attached there, the policy stops the tokens of that one user and nobody else's. It has a gap: the Amazon Bedrock console creates a new IAM user for every long-term token it generates, so tokens generated in the console later aren't covered.